A language-tutoring app has a TypeScript web server for live lessons and a Python job that grades essays overnight. Both must call Claude through the company's Google Cloud project, and the developer needs to know which packages to add to each codebase.

The offering is Claude Models on Google Cloud (Anthropic managed), the Claude API run by Anthropic with access and billing through Google Cloud. Its SDK client, `AnthropicGoogleCloud`, is in beta and is packaged differently in the two languages. Python gets it through the `google_cloud` extra of the `anthropic` package:

```bash
pip install -U "anthropic[google_cloud]"
```

TypeScript gets it from this npm package:

```bash
npm install @anthropic-ai/google-cloud-sdk
```

In both languages the client resolves Google credentials and builds the base URL from the project, location, and workspace ID, so neither service has to construct the address.